**Can Claude cite text that I put in a document's title or context field?**

*I stuffed a short summary into `context` on my document block and turned on citations. Will Claude quote from that summary too?*

No. With the citations feature of the Claude API, the only citable material is text inside the `source` of a `document` block. Both `title` and `context` are optional, and the model does receive them, but neither one is used as cited content. Move anything that needs to be citable into `source`.

```json
{
  "type": "document",
  "source": {
    "type": "text",
    "media_type": "text/plain",
    "data": "The grass is green. The sky is blue."
  },
  "title": "My Document",
  "context": "This is a trustworthy document.",
  "citations": { "enabled": true }
}
```

Here the two sentences in `data` can be cited, while "This is a trustworthy document." cannot.